The `/merger-model` command belongs to the Investment Banking plugin in Anthropic's GitHub repository anthropics/financial-services. It builds an accretion/dilution merger model, and the plugin's README lists it as "Accretion/dilution M&A analysis", where M&A stands for mergers and acquisitions. Its definition is kept in the file `plugins/vertical-plugins/investment-banking/commands/merger-model.md`, whose front matter gives this description:

```
description: Build an accretion/dilution merger model
```